Legacy ZDR (zero data retention) is the condition under which accepting the Platform Zero Data Retention terms in Anthropic's Verification Portal gives a company's workspaces access with ZDR to the Claude models that the terms cover. That access is broad. Once on, it reaches every workspace without 30-day retention in the organization that serves the company's customers ("end customers"), and the Default Workspace is included. The workspace for end customers who aren't eligible therefore has to be set up before their requests are sent to these models.